**Finding a result in an Agent Skills eval workspace**

To see what a test run created, open the `outputs/` folder under that test case's `with_skill/` or `without_skill/` directory. Token usage and duration for the same run are next to it in `timing.json`, and the outcomes of its pass/fail checks, called assertions, are in `grading.json`. Statistics aggregated for a whole pass through the eval loop are stored higher up, directly in the `iteration-N/` directory, in a file named `benchmark.json`.